**Q: I've done plenty of OpenID Connect. For MCP, is fetching `/.well-known/openid-configuration` enough to get the authorization server's metadata?**

Not by itself. In the Model Context Protocol (MCP) specification, version 2026-07-28, the client sends GET requests to the authorization server and tries OAuth 2.0 Authorization Server Metadata and OpenID Connect discovery endpoints in priority order. The authorization server returns its metadata.

For the issuer `https://auth.example.com/tenant1`, which has a path component, the order is:

```
https://auth.example.com/.well-known/oauth-authorization-server/tenant1
https://auth.example.com/.well-known/openid-configuration/tenant1
https://auth.example.com/tenant1/.well-known/openid-configuration
```

For `https://auth.example.com`, with no path, clients try:

```
https://auth.example.com/.well-known/oauth-authorization-server
https://auth.example.com/.well-known/openid-configuration
```

The `issuer` value in the returned document must be identical to the issuer identifier used to construct the URL. If the two differ, the client must not use the metadata.